**`system/informational` messages in stream-json output**

`system/informational` is the message kind that carries warnings and notices raised during a turn in stream-json output. Version 0.3.283 of the Claude Agent SDK for TypeScript began including these messages. Before that version, stream-json output dropped such warnings and notices, so a host reading the stream did not receive them.